**`output_config.format` and fallback credit retries**

`output_config.format` on a request removes one way of redeeming a token in Claude's fallback credit beta (`fallback-credit-2026-07-01`). A retry that appends the refusal's assistant message is rejected with:

```text
fallback_credit_token: the appended-assistant retry form is not available for requests with output_format set; resend the original request body (without the appended assistant message) to redeem this token.
```

The message says `output_format`, but the setting that it refers to is `output_config.format`. Resend the request without the assistant message. If server tools also ran, the token can't be redeemed in either form.